Editors at a crossword publisher get a spending cap per puzzle batch. One editor's note goes through moments before the cap, gets no reply, and the screen asks for an approval where an out-of-funds notice was expected.

This matches the budget rules in a Claude Managed Agents (beta) session with async tools. At the budget, the server ends some of the agent's scripts itself. A message that the API accepted just before the cap waits at least until you raise or remove the budget, so the note stays unread until then.

When a call waits on you, the thread goes idle with `requires_action`. After your answer, the script continues or the server ends it. The `budget_reached` reason follows once no script is open, so the app should present the approval first and expect `budget_reached` afterward.